**One setting that caches each turn of a thread**

To have every turn of a Claude API message thread (beta) reuse cached history and add itself to the cache, you don't need to mark blocks by hand. A single request-level field does it, and the API applies it to the final block of `messages` that can be cached. Repeat it unchanged on each later turn, because a different value returns a 400 `thread_fingerprint_mismatch` error. That field is the top-level `cache_control`, set here in Python on the request that creates the thread:

```python
first = client.beta.messages.create(
    model="claude-opus-5-6",
    max_tokens=1024,
    cache_control={"type": "ephemeral"},
    system="You answer questions about library loans.",
    messages=[{"role": "user", "content": "How do I renew a book?"}],
    thread={"type": "create"},
    betas=["message-threads-2026-08-12"],
)
```